The synthesize-research skill in Anthropic's product-management plugin sizes opportunities by estimating four things for each research finding or opportunity area. Addressable users is the number who could benefit, estimated from product analytics, survey data or market data. Frequency is how often affected users encounter the issue: daily, weekly, monthly or one-time. Severity is how much the issue impacts users when it occurs: blocker, significant friction or minor annoyance. Willingness to pay asks whether addressing the issue would drive upgrades, retention or new customer acquisition.